At the end of the day, a tech lead wants to know which of the coding tasks he handed to Claude actually ended in a pull request. Agent view in Claude Code, the single list of a user's sessions, offers two cues. Each row has status indicators, and peek, the look at a session's last turn that comes from selecting it, includes a title. Together, Anthropic says, these make it easy to scan which sessions produced a PR. Anthropic listed this among the patterns from early users, under the label "See what shipped," when it introduced agent view on May 11, 2026. The lead runs `claude agents`, reads the indicators down the list, and selects sessions to check their titles in peek.